**Q: Our page already registers a few WebMCP tools. I assume WebMCP Evaluator only suggests new ones and ignores what we've built. Is that right?**

No, existing tools get their own part of the plan. WebMCP Evaluator, the Claude marketplace plugin that reviews one public HTTPS page for AI agent readiness, includes a part called "Registered tools." It lists the WebMCP tools that the page already registers and gives each of them one of three marks: keep, rename, or fix its description. Your existing tools would therefore appear in the plan with a verdict on each. Suggestions for new tools come in a separate part of the build plan, called "Recommended tools."